**Q: I'm new to Zoom Phone. I assumed `phone:master` is only about voice calls, so texting and faxing wouldn't be part of it. Is that so?**

That assumption is mistaken. Zoom's classic OAuth scope `phone:master`, which views and manages all sub accounts' Zoom Phone information, includes SMS and fax APIs, according to the scope reference in the partner-built Zoom plugin of Anthropic's knowledge-work-plugins repository. For text messaging it lists Post SMS message, Get SMS by message ID and Get account's SMS sessions, plus the campaign APIs List SMS campaigns and Assign a phone number to SMS campaign. For fax it lists Download fax file, Get account's fax logs and Get extension's fax logs.